**Pause state as an outside edit in `ant apply`**

Pause state on a Claude API deployment is treated by `ant apply` (`ant` CLI 1.30.0 or later) like any edit made outside the project's files. Three events since the last apply cause a refusal: a pause, an unpause, and the automatic pause the server applies after a failed run. `--force` clears the refusal, with two limits. It overwrites any other changes people made, so check for those beforehand and use it for that apply only. It also does not unpause the deployment.